**Why session history is incomplete evidence after a pause**

To learn what tools really did around a pause on a self-hosted Claude Managed Agents server, consult each tool's own records. History can omit web fetches and searches that ran, and it can mark a dispatched call as interrupted though it completed, whether MCP or custom. Retries of MCP tool listings are possible too. Since your own application can begin a custom tool call even when the agent is `paused`, shut that application down.